**Q: I work at a small nonprofit and we keep our records in Blackbaud. Is there any way to look at that data from inside Claude?**

Yes. The Claude marketplace on claude.com lists a Blackbaud plugin, described as a way to "Search, explore, and query Blackbaud data". The listing says that it lets you query, explore and combine Blackbaud data directly from Claude, so you can look up your organization's records while working in Claude. Combining data is named alongside querying and exploring it. The plugin's page is at claude.com/marketplace/plugins/blackbaud, and it carries an "Add to Claude" link that opens in a new tab.